# Decision Guide: Permission Mode for Jobs in claude-code-action

This guide applies to workflow jobs in the `anthropics/claude-code-action` repository and follows its CLAUDE.md.

**What does auto permission mode do?** With `--permission-mode auto`, CLAUDE.md explains, a tool call that needs permission and falls outside the allowed tools runs only if Claude Code's safety review passes it.

**Which model is the job using?** Choose `claude-opus-4-6` or a newer model. On a model older than `claude-opus-4-6`, Claude Code falls back to its default permission mode.

**Will the action select auto mode without the flag?** By default it does, as implemented in `src/modes/permission-mode.ts`. The exceptions are:

- `allowed_non_write_users`
- `allowed_bots`
- a custom `ANTHROPIC_BASE_URL`
- `path_to_claude_code_executable`
- a `settings` input that sets a base URL or another mode, or that is a file path

**Can the flag be left out, given that default?** Not in this repository. Its workflows still pass `--permission-mode auto` for two reasons: the workflow hardening check needs to see it, and a later change to the default then can't weaken the workflows.

**What if the job cannot run in auto mode?** Add it, with the reason, to the matching exemption table in `.github/scripts/check_workflow_hardening.py`. Once it appears in `EXEMPT_FROM_AUTO_MODE`, it must not set any permission mode. A job that cannot use the egress-firewall runner is handled the same way, through its own matching table.

**Is turning off the check an option?** No. CLAUDE.md says not to skip or weaken it. Whatever the mode, keep the workflow's `permissions:` block minimal and never print tokens or environment variables in the logs.